**Q: If the glossary already decodes names and terms, why does the memory-management skill in Anthropic's productivity plugin also keep people, projects and context folders?**

Those folders serve execution rather than quick decoding. The skill describes `memory/people/`, `memory/projects/` and `memory/context/` as holding rich detail, such as full profiles, history and context, for when it is needed to carry out a task. Its fictional example is drafting an email to "todd" about "the PSR". The working-memory file `CLAUDE.md` supplies that Todd is Todd Martinez and that PSR means Pipeline Status Report, while `memory/people/todd-martinez.md` adds that he prefers Slack and is direct. The skill is in the anthropics/knowledge-work-plugins repository on GitHub.